**Update Bundle Repositories: effects of an accepted former name**

Update Bundle Repositories changes which GitHub repositories a Claude Tag Bundle grants access to. If it accepts a former name that another repository or GitHub organization has since taken, two things happen. The Bundle gains access to whatever now holds the name, and it loses any renamed repository or GitHub organization that the request left out. A saved list with stale names can therefore grant a different repository than you intended. The endpoint is part of the Claude Tag API, a beta limited to Claude Enterprise organizations.